Setting up monitoring access for Claude Code, a systems technician at a university lab runs into practical questions. Which settings does the server read? Can it start without a container? How should permissions be arranged, and which tools are worth enabling?

The Grafana (self-hosted) plugin includes a component for these questions. Besides the Grafana server that runs on the user's computer, it contains `grafana-mcp-tools`, which covers how to install, configure and use the Grafana MCP server (`mcp-grafana`) effectively. Its topics include setup via Docker or binary, environment variables, CLI flags, choosing tools, RBAC (role-based access control) and best practices. Although `grafana-mcp-tools` covers binary setup, the plugin itself requires Docker and a Grafana service account token.